Designing a database table to store what each role in his company may do, Kwame first has to decide on columns. He plans one fixed list of allowed verbs that applies to every row.

His data comes from the Claude API's List RBAC Role Permissions endpoint, a beta endpoint available only to Claude Enterprise organizations. Every item it returns is a `BetaRBACRolePermission` object with three fields. `type` is always `"rbac_role_permission"`. `action` is a string naming the action granted on the resource. `resource` says what the permission applies to.

```json
{
  "action": "chat",
  "resource": {
    "organization_id": "3c4f5e6d-7a8b-49c0-9d1e-2f3a4b5c6d7e",
    "type": "organization"
  },
  "type": "rbac_role_permission"
}
```

The vocabulary of `action` follows the kind of resource: a `connector_scope` resource carries `grant`, for example, while an `organization` resource can carry `chat`. Kwame therefore stores action and resource together and interprets them as a pair.